Surveys and inquiry forms are two examples of the wide range of forms that can be created and published from a chat with Claude. The design is interactive: structure, questions, choices, and branching logic are settled through conversation. This capability comes from the Ninout connector in the Claude marketplace, the official plugin for the platform behind Ask One, CREATIVE SURVEY, and Fan Fan Fan.